**How to install and set up Claude for Financial Advisors**

Claude for Financial Advisors is Anthropic's plugin of advisor workflows (skills) for Claude Cowork.

**Step 1. Note the terms.** The project is a reference implementation offered AS IS, without warranty. It is neither actively maintained nor monitored, contributions are not accepted, and issues and pull requests may go unanswered.

**Step 2. Install.**

```
claude plugin marketplace add anthropics/claude-for-financial-advisors
claude plugin install claude-for-financial-advisors
```

**Step 3. Match your firm's tools to the connectors.** A connector lets Claude reach a third-party system. The README lists 23: 55ip, Addepar, BlackRock, Black Diamond, CAIS, Capital Group, Conquest Planning, Envestnet Tamarac, FINNY, Flourish Financial, Franklin Templeton, iCapital, Invesco, Jump, MoneyGuide, MSCI, Nevis, Orion Advisor Solutions, Schwab, Vanguard, Wealthbox, Wealth.com and Zocks. Others were already available in Claude, including Microsoft 365, Salesforce, Box, FactSet, S&P Global and Morningstar.

**Step 4. Run `/onboarding`.** The guided first-run setup learns about your firm, your priorities and your tech stack, connects your tools, and finishes with a sample demo. During setup you choose which tested partners to connect. The README names those as BlackRock, Charles Schwab, Addepar, Envestnet, iCapital, Orion, Wealthbox, Wealth.com and Zocks.

**Step 5. Move on to a working skill.** If you have a prospect's statements, `/prospect-intake` normalizes them and returns a summary, a handoff for an analyst and a what-to-expect memo.